**Q: I was logging in to Claude Code through our Claude apps gateway, walked off for lunch at the "confirm account" step, and came back to a timeout. Am I logged in or not?**

You aren't; Claude Code stored nothing. During a Claude apps gateway sign-in, the gateway names the account that signed in, and Claude Code asks you to confirm it before saving the credential. You left that confirmation open past the sign-in's own expiry, and the gateway had issued no refresh token that could renew it. When you continued, you got:

```text
Sign-in timed out while waiting for you to continue. Try again.
```

Run `/login` again, and this time confirm the account before the sign-in expires.